Claude's Microsoft 365 connector, on Team and Enterprise plans in chat and Cowork, has Claude ask for confirmation each time before sending a Teams chat message or posting or replying in a channel. Two exceptions exist: the admin set that Teams tool to Always allow on or after November 9, 2026, or the organization first added the connector after November 9, 2026. Claude then asks by default, and the user can choose Always allow if the admin allows it. An earlier Always allow choice can take effect right away. Organizations that have enabled HIPAA don't get these exceptions.